**Turn-scoped system message: one turn of rendering, no deletion**

The turn-scoped system message is a variant of the mid-conversation system message (a `role: "system"` entry in `messages`) in the Claude Messages API. It renders for a single turn, and after that it costs nothing. The developer does not have to remove it, so the history stays as it was sent. It is built for reminders that a harness, the code driving an agent loop, issues after each batch of tool results, such as "request independent reads together," when only the latest copy should reach the model.